Overnight, the outage channel of a regional internet provider goes silent for hours, yet Claude keeps reading it. The network team's developer expected the default, under which Claude can stop reading a quiet channel, because the channel's `reply_mode` is `null`.

Before Claude's first use there, the shift lead had attached the channel to an on-call setup. In Claude Tag, a channel that stores no reply mode and was attached that way can start at `always_awake` (**Always awake** in claude.ai). In this mode Claude acts as under `automatic`, replying when it can help, but it doesn't stop reading the channel on its own. The person who attached the channel can pick another mode.

Code built on the Claude Tag API (beta, Claude Enterprise organizations only) should therefore allow for `always_awake` in such a channel, even though its JSON shows `null`.